**If I run `/claude-api managed-agents-secure`, it auto-hardens my agent, correct? I'm wary of pointing it at production.**

It does not harden anything on its own. The subcommand, part of the `claude-api` skill bundled with Claude Code, makes no changes while it compares an agent in Claude Managed Agents (beta) with the "Secure your Managed Agents deployment" guide. What you receive is a report with three kinds of content. First, it names every setting that should change, together with the recommended value. Second, it raises the questions that nobody but you can answer. Third, it states what it did not read. Applying the recommendations is a separate action from the check.